Can an agent be built visually on `claude-sonnet-4-6` or `claude-opus-4-6`? Yes, both are supported. The other Sonnet choices are `claude-sonnet-5`, `claude-sonnet-5-5` and `claude-sonnet-5-6`. The other Opus choices are `claude-opus-4-5-20251101`, `claude-opus-4-7`, `claude-opus-4-8`, `claude-opus-5`, `claude-opus-5-5` and `claude-opus-5-6`. All of them are usable for agents in the Claude Console agent builder, the visual interface for Claude Managed Agents that is in beta on every model.